A pub-quiz company generates questions with Claude and gives hosts a "report a problem" button. The developer wants every report to carry something that identifies the exact API call, in case it needs to be raised with Anthropic.

The request ID serves that purpose. The Anthropic Python SDK takes the `request-id` response header and sets it as the `_request_id` property on the object that most methods return, including `client.messages.create()`. Include the value when you report a request to Anthropic.

```python
from anthropic import Anthropic

client = Anthropic()

message = client.messages.create(
    max_tokens=1024,
    messages=[{"role": "user", "content": "Write a geography quiz question."}],
    model="claude-opus-5-6",
)
print(message._request_id)  # for example, req_018EeWyXxfu5pfWkrYcMdjWG
```

The leading underscore is misleading here: `_request_id` is public, so the quiz tool can store it alongside each question. Other properties, methods and modules with an `_` prefix are private unless documented otherwise.